For web fetch in the Claude Messages API, `max_uses` is tallied over a turn, which may cover several requests. A request belongs to the ongoing turn if it resumes after `pause_turn` or if its final message consists solely of `tool_result` blocks. Fetches from the turn's earlier requests reduce what remains, except those Claude ran from code execution through dynamic filtering. Resuming with a resumption token, part of the beta Resumable Messages feature, switches the limit to apply per request rather than per turn.